Tests for a Ruby parking-permit chatbot start failing with 401 in the middle of a Claude Code session. The developer, who signed in earlier through the `ant` CLI, is tempted to say "just refresh my login for me" and let the assistant run the command.

Who runs it matters. The `anthropic` Ruby gem, through at least version 2.22.0, reads an `ant auth login` sign-in but doesn't renew it after it expires; `ant models list` performs the renewal. With Claude Code's Bash sandbox on, a run of that command by Claude Code itself can't save the new token, and the user may then have to sign in again.

The developer should type the command personally at the Claude Code prompt, with a leading exclamation mark:

```
! ant models list
```

Should that fail, a fresh sign-in is entered the same way:

```
! ant auth login
```